# How the Anthropic Terraform provider authenticates on cloud platforms

When the `provider "anthropic"` block sets `platform` to a cloud value, the credential comes from that cloud's own mechanism.

**AWS signing.** Claude Platform on AWS (`"aws"`) and Claude Managed Agents on Amazon Bedrock (`"bedrock"`) both use signed requests. The signing credentials have two possible origins: the default AWS credential provider chain, or a named AWS profile given in `aws_profile`. The `aws_account_id` argument acts as a guard, since the provider refuses to continue with credentials that belong to a different account.

```hcl
provider "anthropic" {
  platform       = "bedrock"
  aws_region     = "us-east-1"
  aws_account_id = "123456789012"
  aws_profile    = "agents-deploy"
}
```

**Bedrock exclusions.** An Amazon Bedrock API key is not an alternative to signing, because Claude Managed Agents doesn't accept one. The presence of the `AWS_BEARER_TOKEN_BEDROCK` environment variable is enough to halt the provider, so unset it before running Terraform. A Bedrock block also can't use `api_key`, `auth_token` or `profile`, nor `organization_id` or `base_url`. All five are unavailable on that platform.

**Google Cloud.** For Claude Models on Google Cloud (Anthropic managed), selected with `"google_cloud"`, the provider relies on Application Default Credentials. Authorization then depends on IAM. The account behind the credentials needs an IAM role on the project, and any resource with organization-wide effect requires `roles/claude.admin`. Examples include `anthropic_external_key` and `anthropic_workspace`.

| Platform | Credential source |
|---|---|
| `"aws"` | Default AWS chain or `aws_profile` |
| `"bedrock"` | Default AWS chain or `aws_profile`, with `AWS_BEARER_TOKEN_BEDROCK` unset |
| `"google_cloud"` | Application Default Credentials |